Stitching delta events (a stream's incremental updates) together to recover content, tool inputs, stop reason and usage is work that a C# developer using the Claude API should leave to the SDK. All four already end up in one object that the Claude API C# SDK constructs from the stream: the final `Message`. It is available through `.Aggregate()` on the stream, or through `Message()` on a `MessageContentAggregator` that collected the events.